**Server tools and the valid form of a fallback credit retry**

Server tools determine how a token from Claude's fallback credit beta (`fallback-credit-2026-07-01`) can be redeemed. When they ran before the refusal, the retry has to continue the partial response, which means appending the assistant content from the refusal. There is one dead end: if the same request also set an output format (`output_config.format`) or forced a tool (`tool_choice` of `any` or `tool`), the API rejects both retry forms, with and without the appended content, and the token can't be redeemed.